A comic-book collector uploads a list of several hundred issues, and a valuation agent on the Claude API works through it slowly. Its price tool takes one issue ID per call, and its sales-history tool returns ten rows per page, so the agent keeps going back for more.

Letting each tool call return more shortens a heavy task like this. The developer can change the price tool to accept several IDs at once and raise the page size of the sales-history tool. The same data then arrives in fewer calls, and each call avoided is one less wait for a first token.

Larger results have a price of their own. They add input tokens, and the context grows faster as results accumulate. The developer weighs those against the calls saved, rather than choosing the largest page possible, and confirms the choice on the eval.